When the Claude Cookbook's `research-agent` container answers a single question and then quits with exit code 0 instead of starting a server, the reason is a missing `serve` argument. In that case the text in the `PROMPT` environment variable is handed to `research_agent.agent.send_query()`, the query function of the Python Claude Agent SDK research agent. Two files in the `hosting/` directory of the "Hosting your agent" recipe produce this behavior: `entrypoint.sh` checks for `serve`, and `run_once.py` makes the call and exits.